**Got this from the Claude API: `Access to this model requires an access grant your request does not have.` Where is that coming from?**

That message comes with a 403 Forbidden (`permission_error`) and originates at the model server. Your request passed the Claude API's own access check, and the model server then denied it. This happens rarely.

The wording separates it from the other causes of a 403: an organization or workspace that isn't allowed to perform the operation, or an access requirement such as a region restriction or identity verification. The general fix for a 403 is to check your organization's access and workspace settings in the Console. The error is not retryable.